**A refused authorization request right after a scope change**

A developer edits the scopes on an OAuth app's **Permissions** tab in the Claude Console, immediately sends a pushed authorization request, and sees it refused. The edit takes a few minutes to reach `auth.claude.com`, so a short wait and a resend resolve it. A refusal also comes when the requested scope isn't one that the app has at all, for example `offline_access` while **Offline access** is off. For apps that use Linked billing, in beta under Claude Platform OAuth, `auth.claude.com` reports both situations as `invalid_scope`.